**Can one deletion rule describe both bucket types?**

*I'd like to write "objects are deleted at 28 days old" once and have it cover our S3 and Cloud Storage EFS buckets. Accurate?*

It fits only one of them, because the trigger differs. Both buckets hold Sealed Safety Data (prompts, responses, and model reasoning, encrypted in Anthropic's format) for Enterprise Frontier Safeguards (EFS), which is in beta.

- **Google Cloud Storage:** the object's age is the trigger. The bucket's lifecycle rules delete each object after it's 28 days old and permanently remove it at least a day later.
- **Amazon S3 on Claude Platform:** the contents are the trigger. Anthropic deletes an object once everything in it is past the retention period, up to 28 days after the request is sent. Old versions and some objects stay longer.